An identity administrator at a university copied an invitation script from a friend whose company uses a Console organization. The script assigns `developer` to everyone, but the university runs Claude Enterprise, and she wonders which values apply there.

The accepted values for `role` in the Claude API's beta Create Invite endpoint, `POST /v1/organizations/invites`, depend on the organization type. A Claude Enterprise organization accepts only `user` and `managed`, so `developer` has to go. Scopes, the permissions carried by the key, matter for the second value: inviting someone as `managed` needs the `write:rbac_groups` scope on top of `write:members`. A key holding just `write:members` is not enough for this body:

```json
{"email": "lecturer@example.com", "role": "managed"}
```